**Changed a role's connector permissions five minutes ago and my teammate sees no difference. Did it fail to save?**

It may simply not have taken effect yet. Custom role changes in Claude Enterprise, including connector permission changes, may take up to 15 minutes to apply. Members may also need to refresh their browser to see the updated access. Wait out that window and ask your teammate to refresh. If the access still looks wrong afterward, open the "⋮" menu on their row in Organization settings > Members and select "View effective role," which shows each capability, admin permission and connector they have and which role grants it.